A person's own mobile number is what they sign in with when checking Indian electricity, water, piped gas, mobile postpaid or broadband bills through one Claude plugin, and the bills visible to them are theirs alone. The marketplace listing puts it this way: "You sign in with your own mobile number and see only your own bills." The plugin in question is MyBills AI.